Finding out which files an agent lost to tool-result clearing on the Claude API takes a reconstruction of tool-call order. Collect the `tool_use` blocks from assistant messages, and put those preceding the last clearing turn in `seq_before` as (turn, name, path) tuples. With `keep` recent tool uses spared, `seq_before[:-keep]` is cleared and the tail remains:

```python
surviving_reads = [
    (t, p) for tu in seq_before[-keep:] for (t, n, p) in [tu] if n == "read_file"
]
```

Earlier clearing events are ignored, which can misclassify a cleared-then-re-read file when clearing fired more than once. The Claude Cookbook's March 20, 2026 context engineering notebook implements this in Python as `show_cleared_reads`.